# Decision guide: should your Claude Code plugin set a `version`?

Claude Code replaces a user's cached copy of a plugin only when the version it computes changes. Whether a `version` field in your manifest (`plugin.json`) controls that depends on how the plugin reaches users.

**You want users to move only when you declare a release.** In a marketplace added by source, pin the field:

```json
{
  "version": "1.0.0"
}
```

Everyone stays on the cached copy until you edit that string, no matter how many commits land in between.

**You want users to follow your commits.** Omit `version` from the manifest and also from the marketplace entry, since either one overrides the fallback. A `github`, `url`, or `git-subdir` plugin is then versioned by the source's commit SHA shortened to 12 characters, and `git-subdir` adds a hash of the subdirectory path. A relative-path plugin inside a Git-hosted marketplace takes the commit SHA of the installed directory.

**Your plugin uses a `command` source.** Pinning doesn't freeze the version, because a hash of the command's output is always part of it. A manifest version becomes a prefix, giving `<manifest version>-<hash>`, and without one the version is the bare 12-character hash. Setting `version` in the marketplace entry is pointless here, because it's ignored.

**Your marketplace is hosted on claude.ai.** The plugin's version is the one claude.ai records for it. Claude Code doesn't read the manifest's `version` for these plugins.